# Two engineers discuss a refusal that never fell back

*Both work on an agent that uses message threads, the beta Claude Messages API feature that stores a conversation so each turn sends only new messages. They run Claude Opus 5.6 on the Claude API with server-side fallback.*

**Ines:** We listed Claude Opus 5.5 in `fallbacks`, yet a continue request came back refused. No error, and no fallback answer.

**Tomas:** The API may have skipped it. When it can't rebuild a thread's conversation for a fallback model, it passes over that model silently. That might happen to Opus 5.5 on an Opus 5.6 thread, or to Claude Sonnet 5.5 on a Sonnet 5.6 thread. If nothing is left to try, the original refusal is what you receive.

**Ines:** How would we reach Opus 5.5, then?

**Tomas:** Send the entire conversation with no `thread` field.

**Ines:** Any side effects?

**Tomas:** An unthreaded request that falls back starts sticky routing, the same as a create request that does. For roughly an hour, later create requests for that conversation might go straight to the fallback model if they include `fallbacks`. Those turns aren't stored, and each answered one starts the hour over. Continue requests are unaffected, and sticky routing doesn't apply to organizations or workspaces using zero data retention or customer-managed encryption keys.

**Ines:** In future threads, could we strip `fallbacks` out halfway through?

**Tomas:** Not on a continue request. That returns a 400 with `thread_fingerprint_mismatch`, and so does adding it late. You pick at creation: all requests or none. Changing the value of `fallbacks` from one request to the next is allowed.